MCP Tasks extend how long an MCP tool call can last in Claude Managed Agents (beta): past the usual MCP tool time limit and up to 24 hours. The agent can do other work in the meantime, and the script gets the result when the task ends. The session must have async tools. The MCP server must support the MCP Tasks extension and protocol version `2026-07-28`, and it determines which calls become tasks.